A pie chart seemed the natural way to show where the saved seconds came from after a sports match recap generator on the Claude API was sped up. The analyst drawing it finds the slices will not fill the circle. That is expected of a measured latency search, a staged comparison of many speed changes on an eval. Each kept change's share is measured by removing that change alone from the final setup and watching seconds, quality and cost per task move, with all the other changes still switched on. Latency changes interact, so these shares need not add up to the whole gain over the baseline, the setup in use before tuning. The analyst can read each share as the effect of dropping that one change, and take the total gain from the direct comparison of result and baseline.